Mei, a solutions consultant, read a Zoom article about transcribing support calls and forwarded it to her developer as the basis for a build. He replies by asking whether he should take the addresses and request fields from the article's wording.

He should not. The Zoom plugin for Claude, in the anthropics/knowledge-work-plugins repository, sets out the distinction in its Scribe "Samples Validation" reference. Zoom's blog posts `introducing-zoom-ai-services` and `voice-insights-modernize-customer-support-with-scribe` are useful for scenario framing, but they are not authoritative API surface documentation.

Endpoint and request-shape decisions for Zoom Scribe should stay anchored to the AI Services docs and the API Hub inventory. The reference gives their locations as:

```
docs/ai-services/
api-hub/ai-services/methods/endpoints.json
```

Mei can keep using the article to describe the scenario to her client, while the developer takes each endpoint and request shape from the docs and the inventory.